**Before I add it, I want to confirm something. My understanding is that the ORTEX plugin lets Claude look up market data but can't buy or sell anything. Is that correct?**

That matches what the plugin's listing in the Claude marketplace says. The listing describes the ORTEX plugin for Claude as read-only and states that ORTEX never places trades. What the plugin does is bring ORTEX's proprietary stock and financial data inside Claude, including short interest, borrowing costs, options data, fundamentals and prices. By the listing's account, then, you can use it to read data about a stock, but ORTEX will not place a trade in it.